**Q: I'm new to Claude Desktop, and my company runs it through an LLM gateway. What happens when a conversation gets longer than the model can hold?**

Claude Desktop shortens the conversation through a process called compaction. Sessions in both the Claude tab and the Code tab use it to keep a long conversation within the model's context window, which is the number of tokens the model can take in at once.

To compact, the session sends one request that asks the model to summarize the conversation so far. It then continues from that summary. Through an LLM gateway, compaction works only if the gateway streams responses, returns the provider's `usage` object, and forwards errors unchanged.